Specific naming is a habit for shared Claude Cowork skills and plugins that prevents collisions in an organization's plugins directory. A skill called "meeting-prep" may collide with three other meeting-prep skills elsewhere in the organization. A skill called "sales-customer-renewal-prep" won't. The advice covers both individual skills and the plugins that bundle them.